**Nudging Claude once without editing history**

An application wants to remind Claude of something for this turn alone. One approach, appending a regular `role: "system"` message and stripping it from the next request, backfires on models with preserved thinking: removing the message, or changing its words, makes the thinking after it invalid. Regular system messages are for real changes in instructions, sent only when such a change occurs and kept as written from then on. On a Claude model that accepts system messages, the tool for a one-turn reminder is a system message that clears itself.